For information about sites and users in HighQ, Claude has five tools to draw on. Three concern sites: `list_sites`, `get_site` and `list_sitepurposes`. Two concern users: `list_users` and `list_site_users`. They come from the HighQ plugin on the Claude marketplace, whose listing says that access is read-only and always follows existing HighQ permissions.